**PMI meeting pattern in the Zoom plugin**

A PMI (personal room) meeting is created with `type: 3`, meaning recurring with no fixed time, and the setting `use_pmi: true`, according to the meeting lifecycle example in the Zoom plugin (`partner-built/zoom-plugin` in Anthropic's knowledge-work-plugins GitHub repository). The sample also turns on `join_before_host`. It contains neither a `start_time` nor a `duration`. The object is sent to the Zoom REST API with `createMeeting`, the example's helper for creating meetings.

```javascript
const pmiMeeting = {
  topic: 'My Personal Room',
  type: 3,  // Recurring with no fixed time (PMI)
  settings: {
    use_pmi: true,
    join_before_host: true
  }
};

const meeting = await createMeeting(accessToken, pmiMeeting);
```